Writing `docker` alone to take Docker out of Claude Code's sandbox matches only the bare command, because a pattern without a wildcard must match exactly. Covering calls with arguments takes a prefix like `docker *`. These rules come from the syntax used inside the parentheses of a `Bash(...)` permission rule, which allows exact commands, prefixes, and wildcard patterns. Claude Code applies that syntax to every entry of `sandbox.excludedCommands`. The entry below misses any call that passes arguments:

```json
{ "sandbox": { "excludedCommands": ["docker"] } }
```